**I can't touch the MCP server, and its token endpoint is `http://`. Can Claude Code still sign in to it?**

It can. Start Claude Code with `MCP_SDK_GENERATION=v1`, which lets the OAuth token request go over plain HTTP, then sign in again. That gets around the v2 MCP runtime's default refusal of `http://` token endpoints at addresses other than `localhost`, `*.localhost`, `127.0.0.1`, and `::1`.

Two risks come with it. Credentials can cross the network unencrypted. A sign-in to any of your servers, not only this one, can also continue past the issuer check, which guards against authorization server mix-up attacks. Getting the endpoint served over HTTPS remains the better choice.